Getting a tool's result on screen as an interactive in-chat widget takes a fixed sequence of steps, which Anthropic's `build-mcp-app` skill (in the `mcp-server-dev` plugin) describes for the `@modelcontextprotocol/ext-apps` package. A new iframe holding the server's HTML is mounted by the host. Its script registers handlers, runs `await app.connect()`, and receives the tool's return value through `ontoolresult`. Once rendered, the widget responds to the user by calling `sendMessage`, `updateModelContext` or `callServerTool` where needed. What starts the sequence is Claude calling a tool that has `_meta.ui.resourceUri` declared, which identifies the HTML resource for the host to fetch.